**Q: How much detail on side effects does the FDA clinical protocol template in the anthropics/healthcare clinical-trial-protocol skill expect in the stats plan?**

A: Section 9.4.4 asks for four things about adverse events (AEs). Describe how they will be coded, for example with the Medical Dictionary for Regulatory Activities (MedDRA). Explain how they will be calculated, for example counting each AE only once for a given participant. Say how they will be presented, such as severity, frequency and relationship to study intervention by System Organ Class (SOC) and preferred term groupings. Lastly, list what will be reported about each AE; the template's examples are start date, stop date, severity, relationship, expectedness, outcome and duration.